**Q: Help me draw the boxes. With the Python SDK and one sandbox per session, which code lives on the host and which lives in the container?**

A per-session setup for Claude Managed Agents (beta) has two programs with a launcher in between.

* **Host:** `client.beta.environments.work.poller()` claims sessions from the environment's work queue. It uses the environment key, which gives access to every session in the environment.
* **Sandbox:** `EnvironmentWorker.handle_item()` runs the one claimed session. Its client is a bare `AsyncAnthropic()`, and the worker authenticates with `ANTHROPIC_WORK_SECRET`.
* **Launcher:** This is your code that starts the sandbox, for example with `docker run`. It forwards the work item's secret, which Anthropic issues for that session.

Neither the environment key nor your API key should ever cross from the host into the sandbox.